A comic-book publisher is moving its lettering assistant's monitoring feed to a new target. The migration runbook has two last steps: check the new export target, then get rid of the old one. The engineer's role can already view both targets but fails at each step.

These targets are telemetry destinations on Claude Platform on AWS, and each step has its own IAM action. `TestAccountTelemetryDestination` authorizes `POST /v1/organizations/telemetry_destinations/{id}/test`. `DeleteAccountTelemetryDestination` authorizes `DELETE /v1/organizations/telemetry_destinations/{id}`. Both are account-scoped, so naming the assistant's workspace ARN has no effect. The role needs this statement:

```json
{
  "Effect": "Allow",
  "Action": [
    "aws-external-anthropic:TestAccountTelemetryDestination",
    "aws-external-anthropic:DeleteAccountTelemetryDestination"
  ],
  "Resource": "*"
}
```

The engineer passes the new destination's `{id}` to the test route and the old destination's `{id}` to the delete route.